Next year a wearable-sensor maker might sell to clinics. Today its developer only wants safeguards on an internal Claude firmware-notes assistant and is about to confirm that the organization handles no patient data.

For Enterprise Frontier Safeguards (EFS), in beta on Claude Platform, that confirmation in the Verification Portal becomes a record kept by Anthropic, and it has three consequences. Protected health information (PHI) must stay out of the entire organization, across all its workspaces. The organization is unable to turn on HIPAA readiness. The record can be removed only by Anthropic support, and removal can end EFS access and cause the organization's API requests to fail.

Any later clinic workload with PHI would therefore run in another organization, one that doesn't get EFS.